**Q: I inherited a `post-session` script for our Claude Code self-hosted runner with this line at the top. What's it for, and will it clobber our own setting?**

```bash
export GIT_ALLOW_PROTOCOL=${GIT_ALLOW_PROTOCOL:-https:http:ssh}
```

That line restricts the git commands in the hook to HTTPS, HTTP and SSH remotes. The `post-session` hook is the script the runner executes once the Claude Code process has exited, often to push uncommitted work to a rescue branch.

Your own setting survives. If the runner's environment already sets a non-empty `GIT_ALLOW_PROTOCOL` list, the script keeps that list, and `https:http:ssh` fills in only when no such list exists. Self-hosted environments, which run Claude Code cloud sessions on your infrastructure, are a public beta on Team and Enterprise plans.